`enable_autocompaction` is a feature toggle, `true` by default, in the computer-use-best-practices reference implementation within anthropics/claude-quickstarts. It uses the server-side `compact_20260112` feature of the Claude API. When input tokens cross the value of `autocompaction_trigger_tokens`, the server summarizes the older context. The demo applies this only on supported models, which its README gives as Sonnet and Opus, and describes server-side autocompaction as a beta feature limited to the first-party API.